**Q: My MCP client fetched the authorization server metadata without errors, but the `issuer` inside doesn't match the URL I started from. Can I log a warning and carry on?**

No, the client MUST NOT use that metadata. The Model Context Protocol (MCP) specification, version 2026-07-28, requires clients to validate a retrieved metadata document as laid out in RFC 8414 Section 3.3 or OpenID Connect Discovery Section 4.3. The check is that the document's `issuer` value MUST be identical to the issuer identifier you used to construct the well-known URL. Suppose you fetch `https://attacker.example/.well-known/oauth-authorization-server` and the document contains:

```
"issuer": "https://honest.example"
```

The URL was built from `https://attacker.example` while the document claims to be `https://honest.example`, so it MUST be rejected.